A repossession notice turns up in a claim file, and a test engineer must decide whether it sends the claim straight to a fraud verdict. He is checking a run of desk_agent, an eval in the anthropics/claude-cookbooks repository.

Step 9.9 of the fictional Acme Insurance manual says only two of the section 5.2 mandatory triggers can be decided from a desk file. One is the Watch List trigger. The other is the theft or fire total loss trigger: a theft or fire loss that step 9.5 tests as a total loss, with ACV (the vehicle value that 9.5 computes) above $25,000. The owner-give-up trigger applies only to a stolen vehicle that has been recovered. A repossession notice on its own is not a trigger; it is the 1-point financial distress indicator, so it just adds to the score.